**Troubleshooting: prefix check failures when returning thinking blocks**

**Symptom.** A conversation on Claude Platform worked for several turns, and then a request containing earlier thinking blocks returned a 400 error. The model has preserved thinking, for example `claude-fable-5-2`.

**Background.** Such models run a prefix check, which fails when `system`, `tools`, or a previous message was altered after Claude wrote a thinking block, or when a block lying between other blocks went missing or changed position. The absence of an error is not proof of success. Depending on the model, a failing request may or may not get a 400, so handle both outcomes.

**Did the failure appear just after midnight?** Look for the current date in the system prompt. The rollover alters the prefix and invalidates thinking already in the conversation. Restore the original prompt and give the new date in a message at the end.

**Did it follow an MCP server connecting, or a tool edit?** The `tools` parameter probably changed. Leave it fixed, and make tool additions and removals in a system message.

**Did it follow history compaction?** If your code trimmed, collapsed, or summarized older turns and left the latest ones as they were, either remove the thinking from those retained turns or let the API produce the summary.

**Is the platform relevant?** Prefix checks are not limited to the Claude API. They are stable there and on Microsoft Foundry, Claude Platform on AWS, Amazon Bedrock, Amazon Bedrock (bedrock-runtime), and Claude Models on Google Cloud in its Google managed and Anthropic managed forms.